The last cleanup after replacing and archiving a Claude Enterprise MCP tunnel marked "This is a beta tunnel" removes the credentials from every old install. None of the commands should name `mcp-tunnel-3`, which is the new install. On a Docker Compose host, give the full path when deleting the old install's `data/` directory. On Helm, delete the old install's Secret, whose name and namespace are both `mcp-tunnel` by default.